`client.beta.sessions.create`, the Python SDK call for session creation in Claude Managed Agents (beta), checks some things about Model Context Protocol (MCP) servers and leaves others untested. It compares each declared server's host with the environment's networking, and under `limited` networking it returns a 400 error for a host that is not allowed. It also fails if the organization has turned off the MCP connector. Whether the server is reachable, and whether the credentials work, is not validated.